**Q: Why do modernization projects get stuck, in Anthropic's view?**

In describing its webinar "Modernizing Legacy Code with Claude Code," Anthropic states that "most modernization programs stall before the new system ships." It names three problems. The legacy code is poorly documented. The people who wrote that code have moved on. And merely understanding what the code does can cost more than rewriting it, which Anthropic words as something that can happen rather than something that always does. Anthropic's claim is that agents change this situation, and the webinar offers live demos of Claude Code modernizing real codebases.